Finding a free Saturday is the bulkiest thing a wedding-planning assistant does. Claude pulls availability calendars for thirty venues, and all that text sits in the main conversation although the couple only needs a list of open dates.

One self-contained step with bulky intermediate output is the case for a subagent in a Claude API application. The calendar search is delegated, optionally to a cheaper Claude model, and the main model works from the list of dates instead of the raw calendars.

Delegation is a poor fit when the model making the final decision needs the intermediate context to judge well. Suppose the recommendation depends on notes scattered through the calendars, like a renovation or a tentative hold. The deciding model then has to see them, and the step should stay in the main conversation.